**Choosing how much to check before results reach the channel**

To approve each result yourself before it appears in a Slack channel, answer Claude's personal connector prompt with **Allow with review**. To let Claude proceed and stop you only for content that looks sensitive, pick **Allow**, which runs the task in auto mode. Either option lets Claude Tag use the tools connected to your own claude.ai account; they differ in how many results come to you first.